**What is a user profile in the context of Enterprise Frontier Safeguards? Some kind of login for our end customers?**

It's an API record. When you offer Enterprise Frontier Safeguards (EFS) to customers, which is in beta, a single workspace can carry Claude requests from many of them, so the workspace alone can't show whose request is whose. The user profile fills that gap: it lets Anthropic tell one customer's or application's requests apart from your platform's own requests and from those of your other customers.

For that to work, every request carries the ID of a user profile. A profile can stand for a customer or for an application.